**`isolation: worktree` in a Claude Code subagent**

`isolation: worktree` is a frontmatter field for a custom Claude Code subagent. It runs the subagent in its own git worktree, a separate working directory with its own files and branch, so parallel edits don't conflict. This subagent file in `.claude/agents/` sets it:

```markdown
---
name: refactorer
description: Applies mechanical refactors across many files
isolation: worktree
---

Apply the requested refactor across every affected file, then run the tests
and report the results.
```

Asking Claude to "use worktrees for your agents" also places subagents in their own worktrees.